**Freeing a repository for another Claude organization's Code Review**

When a different Claude organization should be able to set up a repository for Claude Code Review, the current organization can drop it from its **Repositories** table. This works only if the repository's GitHub organization isn't covered as a whole; under whole-organization coverage, the alternative is switching off **Code review** on that repository's row. Where removal is allowed, an Owner or Claude Ship admin goes to **Organization settings > Claude Ship** on claude.ai, clicks **Edit** on the row, and chooses **Remove repository** at the dialog's bottom.